# From tool line numbers to Python list positions: the arithmetic of `view_range` and `insert_line`

An application that carries out Claude's text editor tool commands often holds a file as a Python list of lines. The tool's numbering differs from Python's, so the conversion needs care.

The `view` command accepts an optional `view_range`, an array of two integers giving the start and end lines. These numbers are 1-indexed, so line 1 sits at list position 0. An end value of -1 means reading to the end of the file. Passing it straight into a Python slice would be a bug, because `lines[0:-1]` omits the final line.

```python
def select_lines(lines, view_range=None):
    if view_range is None:
        return lines                  # the entire file
    start, end = view_range
    if end == -1:
        return lines[start - 1:]
    return lines[start - 1:end]
```

For a 33-line file, `[16, 22]` selects lines 16 through 22 here, and `[16, -1]` selects lines 16 through 33. The function is relevant to files alone: when `path` names a directory, as in `{"command": "view", "path": "src/"}`, `view_range` does not apply.

The `insert` command counts differently. Its `insert_line` names the line after which `insert_text` is placed, with 0 meaning the beginning of the file. That convention matches `list.insert` without adjustment:

```python
def insert_after(text, insert_line, insert_text):
    lines = text.splitlines(keepends=True)
    lines.insert(insert_line, insert_text)
    return "".join(lines)
```

No searching is involved, since `insert` does not look for existing text the way `str_replace` looks for `old_str`.

Both parameters work successfully only when Claude can tell which line is which. Numbering `view` output is optional, but it is essential for these two features.